**Check first, offer second**

A company building on Claude Platform can't promise zero data retention (ZDR) to a customer on a covered model and work out afterward whether that customer qualifies. The verification comes before the offer, except for a model where Anthropic set a later date. Customers who don't qualify get standard data retention on those models. This requirement is the end-customer eligibility check, and its reach is limited to certain models rather than the whole Claude lineup.